**Q: I assumed Claude's Messages access was read-only. After it helps me pick a dish, I still have to text the host myself, correct?**

Not correct. The extension is named "Read and Send iMessages", and it does both: on a Mac, Claude for Desktop can read your messages and also send replies. After settling on what to bring, you can hand Claude the reply in the same conversation:

"Please send Sarah a message back saying I'll bring brownies for 15 people. Let her know I can make a small gluten-free batch too."

To enable this, install the extension from Extensions in the desktop app's Settings. It is a Mac desktop extension and not an iPhone integration, and Claude reads only the conversations you allow it to.